**Reading several subagent preview streams**

A client that watches more than one subagent live in Claude Managed Agents (beta) opens each subagent's thread stream with the `event_deltas[]` opt-in. Every such connection should have its own accumulator, the state in which incoming text deltas are collected, with none shared between connections. Each loop keeps reading until its thread goes idle and then exits. The event that marks that moment is `session.thread_status_idle`, and its `stop_reason` explains why the thread stopped.